**When I drag-select text in Claude Code's fullscreen mode, how does it actually reach my clipboard? I hop between macOS, Linux, WSL and SSH.**

Fullscreen rendering (a research preview) picks the copy path by setup. In a local session, Claude Code runs a native clipboard tool:

* **macOS**: `pbcopy`.
* **Linux**: `wl-copy` under Wayland, or whichever of `xclip` and `xsel` is installed under X11. Both the clipboard and the PRIMARY selection get written, so middle-click paste works.
* **Windows and WSL**: PowerShell's `Set-Clipboard`.

Within tmux, the selection additionally goes to the tmux paste buffer. Over SSH, Claude Code falls back to OSC 52 escape sequences, which some terminals block by default. After every copy, a toast message names the path that was used.